# How to rerun one classifier in Claude Approvals

A Claude Approvals policy can rely on classifiers: Code Review, or a custom classifier that the repository defines in a `.claude/classifiers/` folder. You can rerun a single classifier that your policy uses from a comment on the GitHub pull request.

**1. Check that the pull request qualifies.** It must not be a draft, and it must be outside observe mode. If it comes from a fork, someone with write access has to vouch for the latest commit first.

**2. Post the command.** With write access to the repository, add a new comment and put the command alone on its first line. For Code Review:

```text
@claude approvals rerun claude/code_review
```

For a custom classifier:

```text
@claude approvals rerun repo/change_risk
```

**3. Expect a charge for every run.** A single comment can start more than one run. That happens, for example, when `.claude/classifiers/` folders in several subdirectories each define the classifier that you named. Each of those runs is billed.

**4. Don't rely on the rerun to hold a merge.** The classifier's earlier answer can keep counting until the new one arrives. A pull request whose **Claude Approvals** check is already passing can therefore merge before the rerun finishes.

**5. Know the limit on repeats.** Once a custom classifier has given three answers on the same diff, it normally repeats its last answer when you rerun it. Push a commit that changes the diff to let it run again.